**Q: Our team is going through security plugins for Claude, and a colleague said Anthropic has benchmarked Pi Security's context engine as the best in the industry. Is that where the "industry-leading" label comes from?**

No benchmark is cited for it. The phrase "industry-leading context engine" is Pi Security's own wording in its Claude marketplace listing, which speaks of "our" engine. The full pitch reads: "Integrate Pi Security with Claude to give your workflows superpowers and unlock new ones using our industry-leading context engine." In plainer terms, Pi Security claims that connecting it to Claude improves the workflows you already have and makes new ones possible, and it credits its context engine for that. Treat the label as the vendor's description of itself.